A volunteer coordinator at a food bank wants her colleagues to be able to type "can I use Claude for this?" and get an answer based on the organization's own rules, instead of emailing her director each time. The tool for this is the AI use policy lookup skill in the Claude for Nonprofits plugin, which is installed by default for verified nonprofits.

The plugin has two prerequisites: Skills and Cowork must both be turned on for the organization. Cowork is the mode in which a person hands Claude a whole task and Claude works through it across their files and connected tools. One of the two is not enough, so the coordinator asks the person who administers the food bank's Claude account to confirm that both are enabled before she tells colleagues to start asking Claude about the policy.